An address shaped like `{tenant}.workiom.com/vibe/{appId}/` is where a Workiom "vibe app" runs, inside the Workiom tenant that the address names. Such an app is a static web app that is self-contained, whether it has a single page or several, and it includes whatever assets it requires. Within the Workiom plugin for Claude, the component that generates these apps is workiom-vibe-apps.